**I read that Countersignatory, the Claude marketplace plugin for buying human judgments, charges $1.25 for an answer from a single person. Have I got that right?**

Yes, with one condition attached to the price. The product that can be bought today on Countersignatory is called Check, with the identifier `check.general`. A Check is answered by one screened human, and it costs $1.25 at a 24-hour deadline. That figure belongs to the 24-hour deadline specifically. Countersignatory also publishes urgency multipliers, which appear in the output of its `countersignatory_spot_index` tool, and the free `countersignatory_quote` tool prices a particular task before any order exists. Other markets, such as Consensus of 3 or 5, are not yet live and cannot be bought.